`apply-seccomp` is a helper for the Claude Code sandbox on Linux. Starting with version 2.1.92, released April 4, 2026, the Linux sandbox shipped this helper in both the npm build and the native build of Claude Code. Including it restored unix-socket blocking for commands that run inside the sandbox.